**The 100k floor on the auto-compact window**

In Claude Code, 100k tokens is the smallest auto-compact window that the environment variable for it will produce. Ask for less and Claude Code uses the 100k minimum, with a warning that shows how many tokens it read from your value. Supply something it can't use as a size and it ignores the value, warning that it `isn't a usable size`. The variable is `CLAUDE_CODE_AUTO_COMPACT_WINDOW`.